An eDiscovery (electronic discovery) export, data loss prevention (DLP) enforcement, and a response to an account deletion can each require reading or removing claude.ai chats, uploaded files, projects, and project attachments. The Compliance API serves these purposes with its chat, file, and project endpoints, provided that the organization is on Claude Enterprise. A reviewer who needs the transcript of a Cowork or Claude Code session should look to session transcript retrieval, which is a separate topic.